**Q: We export OTel data from Claude Code. When did fast mode show up for Opus 4.6, and can our telemetry reflect it?**

Fast mode became available for Opus 4.6 in Claude Code 2.1.36, released February 7, 2026. The telemetry support came six days later: version 2.1.41 (February 13, 2026) added a `speed` attribute for fast mode visibility. The attribute was added in two places, OTel (OpenTelemetry) events and trace spans, so `speed` is the name to look for in both. Mind the gap between the releases when you read historical data. Versions from 2.1.36 up to the one before 2.1.41 offered fast mode for Opus 4.6 but did not yet include the `speed` attribute.